Default timeouts and connection limits come with the Anthropic Python SDK, and customizing the HTTP layer should not cost a developer those settings. Building a plain `httpx2.Client` by hand is the wrong route for that reason, and anything from the `httpx` package is ruled out altogether. The classes that preserve the defaults are `DefaultHttpxClient` and `DefaultAsyncHttpxClient`. One of them is what belongs in the client's `http_client` argument, as in `Anthropic(http_client=DefaultHttpxClient(proxy="http://my.test.proxy.example.com"))`.